Makebox Ghl is the connector that ships inside Beauty Salon CRM by MakeBox, a Claude marketplace plugin for hair, nail, lash and barber salons. It connects to the address mcp.makebox.ai. In the plugin's list of included parts, Makebox Ghl appears alongside components such as salon-bookings, salon-no-shows and bring-clients-back, which cover particular salon tasks.